A service may reject signed requests from a Claude Managed Agents session when the signing secret comes from a vault. The signature is calculated inside the sandbox, where the true value is never present, so it is derived from a stand-in string. Substitution happens later, as the request leaves. This limitation of `environment_variable` vault credentials affects clients that derive a signature from the secret, with AWS SigV4 as one example.